**Q: I'd love to stop juggling my schedule by hand. Can Claude on my Android phone find free time, add repeating events, and move meetings around?**

Claude on Android can read and manage your calendar, and it requests calendar access first if you haven't granted it. To check availability, Claude reads the calendar and identifies free slots. To create something, it prepares the event details and adds the event. Recurring events work as well, for example: "Create a recurring workout session every Tuesday and Thursday at 6 AM." You can also ask questions such as "What meetings do I have tomorrow?"

Changing existing meetings comes with a condition: the ability to edit an event depends on your ownership of that event.